**`Esc` in the `Other` row with Claude Code's vim mode**

`Esc` must be pressed twice to cancel a question in one situation in Claude Code's vim editor mode: when Claude has asked a question and you are typing your own answer in that question's `Other` row. If two presses are inconvenient, Claude Code lets you bind another key to cancel the question, which then cancels it with a single key press.